Five principles in Claude Academy's rollout playbook describe the organizations that see the fastest, deepest value from Claude. Executive sponsorship is visible and sustained, going beyond a kickoff email. Curated first experiences guide users to high-value use cases instead of blind experimentation. Connectors, which give Claude access to existing tools, are enabled early. The champion network comes first, so every team has someone who can demo, troubleshoot and evangelize. Governance is defined upfront, with connector approval, skill creation and access policies in place from Day 1.